# Troubleshooting: an account is still blocked in Claude Desktop after the admin relaxed the block

**Symptom.** Standard Claude Desktop shows "This account is not approved by your enterprise admin". In the Enterprise Admin Console, the administrator has already turned off **Block other accounts after a member signs in** (the switch that keeps personal and other organizations' accounts out of the app) or added the account's organization to the **Allowed organizations** list.

**Cause.** While a blocked account is signed in, the device doesn't get changes to the switch or the list.

**Fix when the person has an account in the blocking organization.** They log out of the blocked account and sign in to that organization.

**Fix when the person has no such account.** Remove the block on this one device:

1. Sign out.
2. Quit Claude Desktop.
3. Delete `saved-org-lock.json` from the application data directory.

Deleting the file isn't permanent. Should any user sign in to the organization on this device while the switch is on, the block returns.

**If nobody acts.** The block expires without intervention. It ends at the first start of the app about 30 days after a user last used Claude Desktop on the device while signed in to the organization that set it.

**If the message persists.** Check whether device management has deployed `forceLoginOrgUUID` to the device. Where that key is present, its value decides which organizations are allowed instead of the switch and the list.